`@claude review` and `@claude review always` are comment commands in Claude Code Review that differ in cost. `@claude review` runs a single review and doesn't subscribe the pull request to future pushes. `@claude review always` depends on the repository's **Review runs** setting. In **Once after PR creation** or **Manual** mode, it opts the pull request into push-triggered reviews, so additional cost accrues per push after the comment. In **After every push** mode, pushes already trigger reviews, so the subscription leaves per-push cost unchanged.